Two former colleagues have just quit their jobs to build a scheduling assistant for dental clinics on top of Claude. They are a few months in, with no staff, and one of them asks whether Anthropic has anything set up for companies as young as theirs.

Anthropic runs a program for this group called Claude Startups. It is meant for early-stage founders who are building on Claude. Founders who become members get access to three kinds of things: offers, tools, and events, all intended to help them run their business using Claude. Admission happens by cohort, through an application, so the two founders would need to apply when a cohort is taking applications. The program page states that the current cohort is full and that new applications are not being accepted right now.